`HandleShareStop` runs on `ZoomVideoSDKShareStatus_Stop` in the Zoom plugin's `ScreenShareManager` example for the Zoom Video SDK on Windows. For a tracked share it does three things: it unsubscribes the share window from the share action's canvas if subscribed, drops the tracking record, and invalidates the window to clear it or show a placeholder.

```cpp
auto* sub = FindSubscription(action);
if (!sub) return;

IZoomVideoSDKCanvas* canvas = action->getShareCanvas();
if (canvas && sub->isSubscribed) {
    canvas->unSubscribeWithView(mainShareWindow_);
}
RemoveSubscription(action);
InvalidateRect(mainShareWindow_, NULL, TRUE);
```